**Auditing Claude's browser permissions via the API. Which flags?**

Call the Compliance API's GET `/v1/compliance/organizations/{organization_id}/settings`, which returns an organization's enforced settings, and read these booleans:

- `built_in_browser_enabled` ("Built-in browser") shows whether Claude can open websites with the Claude desktop app's built-in browser.
- `built_in_browser_data_import_enabled` ("Import cookies from other browsers") shows whether members can bring cookies and site data from other browsers into that built-in browser.
- `browser_captcha_attempts_enabled` shows whether members can have Claude attempt CAPTCHAs and other human verification challenges while it works in a browser.
- `browser_sign_in_code_lookup_enabled` shows whether members can have Claude locate and use one-time sign-in codes in a browser.
- `claude_in_chrome_enabled` ("Claude in Chrome") shows whether members can use Claude in Chrome.

Quoted words are admin labels, which can change.